**I heard the Palo Alto plugin for Claude only does a handful of things, maybe a couple dozen commands for firewall rules. Is that right?**

No, its Claude marketplace listing claims considerably more. PanOS MCP, the plugin for Palo Alto Networks PA-Series firewalls and Panorama, is described there as having 117 tools across 16 modules. Security policies are one area, but the listing also names NAT, objects, VPN, logs, WildFire, GlobalProtect and decryption, and it ends that list with "and more," so those eight are not the full set. The listing shows 24 tools by name, from `get_firewall_info` to `get_service_groups`, which may be where the couple-dozen impression comes from. The stated total is 117.